A law firm's technology director already pays for a Thomson Reuters assistant and is asked by partners how it relates to Claude: is one built on the other, or can one call the other? Both hold. At Anthropic's Briefing: Enterprise Agents event in February, Thomson Reuters showcased CoCounsel rebuilt on the Claude Agent SDK. Then Anthropic's "Claude for the legal industry" release added a Thomson Reuters MCP connector, a link that connects Claude to CoCounsel Legal. With that release, Anthropic said, the integration "runs both ways": CoCounsel is built on Claude technology, and Claude can reach CoCounsel Legal. Anthropic said that Harvey, Solve Intelligence, and others were doing the same, as legal tools were increasingly built on Claude.